Amara leads engineering at a small agency that runs Claude API sessions for client projects. She usually learns that a session hit its spending cap only when somebody goes looking, and she wants an alert in the team channel instead.

The Claude API's beta webhooks include an event for a session reaching its budget. Its data type is `BetaWebhookSessionBudgetReachedEventData`, and its `type` is `"session.budget_reached"`. The data has this shape, with placeholder values:

```json
{
  "type": "session.budget_reached",
  "organization_id": "...",
  "session_id": "...",
  "workspace_id": "...",
  "id": "..."
}
```

Her handler matches on that `type` string and puts `session_id` and `workspace_id` in the alert. The `id` field is deprecated, so `session_id` is the one to rely on. The data holds only the type and these identifiers, with no amount among its fields.